# Glossary for Claude Academy enrollment data in the Admin API

**Actor.** The `actor` object says who is enrolled. For a member it reads `{"type": "user_actor", "user_id": "user_01J3K4L5M6N7P8", "email_address": "sam@example.com"}`. Anthropic can add actor types, and the ID and email fields are present for `user_actor` only.

**Counting toward.** The link between an enrollment and an organization or a personal account. It is set by whichever happened first: enrolling on Claude Academy or bringing the course over from Skilljar. When enrolling came first, the organization or personal account signed in at that moment gets the enrollment.

**Course ID and title.** `course_id` identifies the course. `course_title` is its English title, for example `Claude Code 101`, and is `null` for a course that isn't offered to your organization.

**Email address.** `actor.email_address` is the member's verified address. It is `null` when the member has none.

**Enrollment.** An object with the `type` `academy_enrollment` that ties a member to a course. One member never has two enrollments in the same course.

**Listed enrollment.** An enrollment that the Admin API returns: it belongs to a current member and counts toward your organization.

**Move.** A member's transfer of an enrollment from a personal account to your organization, after which it counts toward your organization.

**Skilljar.** The former course site. When bringing a course over came first, the enrollment counts toward the organization or personal account that the member was signed in to when they first brought courses over. If one of those courses counts toward your organization, later arrivals from Skilljar can too.

**User ID.** `actor.user_id`, the same ID that List members returns.